Output that covers exactly the request and goes no further is what Claude Opus 4.8 produces when the effort parameter, its control for capability versus token spend, is set to `medium` or `low`. The cause is the model's strict adherence to effort levels, which is especially pronounced at the bottom of the range. Latency and cost both benefit. The downside appears at `low`, where moderately complex work may receive too little thought.